"Scroll about two-thirds down and look for the third tool call." That is how developers at a catering company point each other to trouble spots in long runs of their menu-costing agent, and the reader often lands on the wrong step.

Claude Managed Agents, in beta on the Claude API and Claude Platform on AWS, allows a direct link. Take the session's URL in the Claude Console and append this, replacing the placeholder with the ID of the event in question:

```
?event={event_id}
```

Following the link opens the session at that specific event in the session viewer. The person on the other end must be a Developer or Admin, because the viewer is accessible only to them.